**The Without programmatic access tab**

**Without programmatic access** is a tab in both the Helm and the Docker Compose deploy guides for MCP tunnels on Claude Platform (research preview). It covers the manual flow, which is fully supported. In that flow you create the tunnel, get its tunnel token, then generate a CA (certificate authority) certificate and register it yourself. The token and your server certificate go to the tunnel stack, the software running in your network, as secrets.